**`psql` exists in my Managed Agents cloud sandbox, but my tests can't reach a local Postgres. Is the server missing?**

The server is installed but isn't started. Cloud sandboxes in Claude Managed Agents (beta), the Anthropic-managed containers for `cloud` environments, include PostgreSQL 16 as both server and `psql` client, and the server is not running by default. It has to be started before your tests can connect locally.

Redis works the same way: Redis 7 comes with its server and `redis-cli`, and that server is also stopped by default.

SQLite is the third database option. You reach it through language bindings, for example Python's module:

```python
import sqlite3
```